**Memory mount directory names and `mount_path`**

The mount directory of a memory store (beta) sits under `/mnt/memory/` in a Claude Managed Agents session's sandbox. Its name is a filesystem-safe slug of the store's display name: letters are lowercased, and each run of non-alphanumeric characters becomes a single hyphen. "Demo Memory" therefore appears at `/mnt/memory/demo-memory/`. Don't build the path by hand; read the exact value from `mount_path` on the session's memory-store resource. On Amazon Bedrock, the agent uses service-run memory tools and no directory is mounted in the sandbox.